**Authenticating a memory store retrieval on Amazon Bedrock with curl**

AWS credentials authenticate Anthropic's curl example that retrieves a Managed Agents memory store (a named container of agent memories) from the beta API on Amazon Bedrock. `$AWS_ACCESS_KEY_ID` and `$AWS_SECRET_ACCESS_KEY` go to the `--user` option, and `$AWS_SESSION_TOKEN` goes in a header named `x-amz-security-token`. The request is signed for the chosen region and for `bedrock` using AWS SigV4, which curl turns on with `--aws-sigv4`.

```bash
--aws-sigv4 "aws:amz:$AWS_REGION:bedrock" \
--user "$AWS_ACCESS_KEY_ID:$AWS_SECRET_ACCESS_KEY" \
-H "x-amz-security-token: $AWS_SESSION_TOKEN"
```